Picture a public HTTP endpoint that serves tools over the Model Context Protocol (MCP), and an application that calls Claude through the Messages API. Joining the two requires no client code for the protocol, because the Messages API can open the connection to the remote server itself. That holds only for publicly exposed HTTP servers; a direct connection to a local STDIO server is not possible. The beta Claude Platform feature that provides this link is called the MCP connector.